**How to follow the sequence in Anthropic's Enterprise AI Transformation Guide**

Anthropic's Enterprise AI Transformation Guide describes a three-step path for enterprise AI transformation. An organization that follows it moves through the steps in this order.

**First, lay the foundation.** The guide places this step at the beginning, ahead of any pilot.

**Next, launch a pilot.** Select the pilots carefully. According to Anthropic, pilots in this step do two jobs at once: they demonstrate value quickly, and they build expertise while doing so.

**Finally, scale impact.** Take the pilots that succeeded and extend them across the business. The guide names two vehicles for this expansion, structured rollout programs and centers of excellence. The word "successful" is part of Anthropic's description of the step: it is the successful pilots that scale.

The guide walks through how to implement the three steps and, in the process, how to carry out three further tasks:

- Identify high-impact use cases that are specific to the organization's industry.
- Build effective business cases that secure cross-functional support, meaning support from several business functions.
- Drive AI upskilling and adoption across the organization.

These tasks are a separate list from the steps themselves. "Lay the foundation," "Launch a pilot" and "Scale impact" give the order of work, while use cases, business cases, and upskilling and adoption are what Anthropic says the reader addresses along the way.